Missing tools after connecting is one of the symptoms covered by the MCP troubleshooting guide in the QuickDesign skill. It describes a claude.ai user who has finished adding the QuickDesign custom connector but finds that the `quickdesign_*` tools are not available. The guide names a stale connector cache as the likely cause and gives one fix, which is to remove the connector and add it again.